A new hire named Tomás tries to install his team's deployment plugin in Claude Code, and the install stops with a message containing this text:

```
Dependency "secrets-vault@your-marketplace" has no git tag satisfying
```

The deployment plugin declares a dependency, meaning another plugin it relies on, with the version constraint `~2.1.0`. Claude Code resolves that range against git tags on the repository hosting `secrets-vault`. Because `secrets-vault` has its own repository and none of its tags satisfies the range, the install fails. The fallback to the marketplace's current copy applies only to plugins that the marketplace references by a relative path.

For a plugin with its own repository, the plugin's author creates the tags. The `secrets-vault` author can tag a release inside the range, such as `secrets-vault--v2.1.0`, by running this from the plugin directory with an `origin` remote configured:

```bash
claude plugin tag --push
```